**For a monthly report on our Claude chat projects, do I have to make 30 daily calls and add them up myself?**

No. Send `starting_date` instead of `date` to the Get Chat Project Usage endpoint of the Claude API (`GET /v1/organizations/analytics/apps/chat/projects`, Claude Enterprise plan, `read:analytics` scope). That turns on rollup mode, which returns one row per entity aggregated over the whole date range. `starting_date` is inclusive, is a UTC date in YYYY-MM-DD format, and can be no earlier than 2026-01-01.

```bash
curl "https://api.anthropic.com/v1/organizations/analytics/apps/chat/projects?starting_date=2026-03-01&ending_date=2026-04-01" \
    -H 'anthropic-version: 2026-10-21' \
    -H "Authorization: Bearer $ANTHROPIC_API_KEY"
```

In rollup mode, counters that can be added are summed across days. A distinct count is never summed where that could double-count, which is a mistake that adding up daily results by hand can introduce.